**Q: Why doesn't `claude mcp get` show the command for a server that came with a plugin? I only see env var names.**

That output is deliberate. Claude Code 2.1.285, released on September 29, 2026, changed `claude mcp get` to hide three things for stdio MCP servers provided by plugins: the command, the arguments and the environment values. Variable names are still shown, which is why you can see which environment variables exist but not what they contain.

The change was described for servers that meet both conditions, meaning they are stdio MCP servers and a plugin provides them. Missing details in this output don't indicate that the plugin's server is misconfigured.